One Python SDK call both registers an end customer and declares them eligible for Enterprise Frontier Safeguards (EFS, in beta) on Claude Models on Google Cloud (Google managed). Gather two IDs first: the default workspace's, and the `elst_` ID of Anthropic's downloaded eligibility list. If the customer isn't listed, the Anthropic account team is the place to ask. The method is `client.beta.user_profiles.create`, used with the beta `platform-efs-attestation-2026-11-05`:

```python
workspace_id = "wrkspc_01JwQvzr7rXLA5AGx3HKfFUJ"
list_id = "elst_011CZkZEw1jJdr7oATSiWoB2"

client = anthropic.Anthropic()

profile = client.beta.user_profiles.create(
    name="Example Co",
    workspace_id=workspace_id,
    betas=["platform-efs-attestation-2026-11-05"],
    policy_attestations={
        "efs_edc_20261119": {"type": "list", "eligibility_list_id": list_id},
    },
)

print(profile.id)
```